The totals don't reconcile at a theater company. Staff reported a dozen failed script uploads to Claude this month, and the developer finds fewer entries in the audit history.

The gap can be normal. The company runs Inference hooks, a Claude Enterprise feature that has an AI security server allow or deny requests, with file checks (beta) turned on. The organization's Activity Feed records files that the server denied and files that proceeded because no verdict could be obtained. Three cases leave no record:

- A file refused for its size.
- A file refused with no verdict.
- A file that proceeds because Anthropic can't read whether the organization may use Inference hooks.

The first two can explain complaints that have no matching entry. The third means a file can go through unchecked without appearing, so the developer shouldn't treat the feed as a complete count of file outcomes.